Samir has added a document lookup to his law-firm knowledge server, but as a resource, not a tool. When a document is missing, he tries to flag the result as failed the way his tools do and finds nowhere to put the flag.

In v2 of the MCP TypeScript SDK, resource and prompt callbacks have no `isError` channel. That flag belongs to tool results. According to the mcp-builder skill's SDK v2 guide in the anthropics/skills repository, these callbacks report failures by throwing `ProtocolError`, the v2 replacement for v1's `McpError`.

This places the failure on MCP's other error channel. Protocol errors are JSON-RPC error responses that the client application handles, and the model never sees them. Samir's resource callback should throw `ProtocolError` when the document cannot be found, and his prompt callbacks should report failures the same way.